**Support macro: "please disconnect, then sign up fresh"**

The help-desk team at a travel-itinerary builder drafts instructions for agencies that need newer payment permissions. The draft tells each agency to cut its existing connection and be registered as a new customer. Both steps should come out.

These agencies pay for Claude usage from their own Claude organizations through Linked billing, a beta feature of Claude Platform OAuth. Moving one from the deprecated scope `org:billing_attribution` to `billing:attribution offline_access` calls for approving again: the app sends the agency through the same approval as its first link, uses the agency's existing user profile, and doesn't unlink it first.

Beforehand, an admin turns on `billing:attribution` and **Offline access** on the app's **Permissions** tab in the Claude Console and confirms that the app has a default workspace. The corrected macro asks the agency only to approve once more.